How much a user has to do is one way to tell Zoom's OAuth flows apart. When a person types a code on a separate device, the flow is Device Code. When a person goes through a consent flow, it is either Authorization Code or Authorization Code + PKCE. When nobody interacts at all, it is Server-to-Server OAuth. The partner-built Zoom plugin in Anthropic's knowledge-work-plugins repository records these differences in its authentication-flows guide.